The Video SDK Android 5-Minute Preflight Runbook is a checklist file at `partner-built/zoom-plugin/skills/video-sdk/android/RUNBOOK.md` in Anthropic's `anthropics/knowledge-work-plugins` GitHub repository. It belongs to the partner-built Zoom plugin, a Claude plugin for planning, building and debugging Zoom integrations. Its opening instruction is "Use this before deep debugging," meaning before deep debugging of a Zoom Video SDK integration on Android. The runbook describes itself as a recommended operational convention and not a required skill file. The skill's entrypoint is `SKILL.md`.